**Our single backend handles every customer, some eligible for zero data retention and some not. How should it route requests, and will anything break when we move it?**

Have the backend pick the workspace per request, using the eligibility results you recorded for each end customer. Eligible customers go through the Claude workspace with zero data retention (ZDR), and the rest go through the one with 30-day retention. As for breakage, some resources are scoped to a workspace, so a workload that changes workspaces can't reach those resources from its old one. Check which resources are workspace-scoped as part of the move. This workspace approach covers the Claude API, Claude Platform on AWS, and Claude Models on Google Cloud (Anthropic managed).